Settle events are the events that resolve work already in progress in a Claude Managed Agents session: `user.tool_confirmation`, `user.tool_result`, `user.custom_tool_result` and `user.interrupt`. They are the only events accepted while a session is at its budget cap. An event that starts new work, such as `user.message`, gets a 400 that names the accepted list. No event resumes the session; that happens only when the budget is changed or removed.